**Last week a customer's profile had a restriction, and today `enforcement_actions` is empty. Did the API lose it? How do I see past ones?**

That's expected behavior if the restriction ended. On a Claude Platform user profile, `enforcement_actions` lists only the open restrictions and bans from Anthropic. Once an action ends, it drops off the list, and the list is empty when nothing is open.

If you need a history, build it yourself by storing the actions as you read them. For example, each time you retrieve or list user profiles, save the entries you see, including the `enac_` ID, `type`, `reason`, `opened_at` and `expires_at`, alongside the profile's `uprof_` ID.